A sales lead at a small printing company asks for a call sheet of customers to phone this week. A colleague writing the workflow wonders whether to attach a saved copy of the page too, just in case.

The answer in Anthropic's small-business plugin is no. Its shared `artifact-style.md` lists this first among the things not to do: "Do not deliver the page twice." A skill publishes the artifact, the HTML page it has built, and never also hands over the same content as a downloadable .html file. The file sums up the rule as "One page, one deliverable."

The rule targets the duplicate .html copy specifically. The same style file says an artifact is additive, so the sales lead still gets the short answer in chat and goes to the published call sheet for the full picture.